**Q: Isn't effort basically the verbosity setting? I want shorter replies from Claude Opus 5.**

That's a common mix-up. The effort parameter controls how much Claude Opus 5 thinks, not how much it says. Lowering it can reduce the volume of thinking, yet it doesn't reliably shorten the response that your user sees.

You're probably noticing a real change: by default, Claude Opus 5's user-facing responses run longer than those of prior Opus models. The way to control their length is to prompt for it explicitly, for example:

```text
Keep responses focused, brief, and concise.
```

Treat these as two separate controls. Effort is for token cost and response time, and the prompt is for the length of the visible answer.